A freelance developer maintains a Model Context Protocol (MCP) server for booking meeting rooms. When a client sends back answers in a broken shape, her handler crashes and the caller gets nothing useful.

The error-handling guidance of Multi Round-Trip Requests (MCP proposal SEP-2322, Final, created 2026-02-03) covers this. Clients return answers to a server's questions in an `inputResponses` object. As with any received request, the server SHOULD validate that the data is a valid `inputResponses` object and that its contents can be parsed correctly.

Protocol errors should produce a `JSONRPCErrorResponse` with an appropriate error code and message. Examples are malformed JSON, an invalid schema, or an internal server error that prevents processing. Valid data that merely lacks a needed answer is a different case, where the server SHOULD send a new `InputRequiredResult`. The current MCP specification remains the authority over this historical record.